**Background subagents in the Claude Code desktop app and VS Code**

The desktop app and VS Code changed how they run subagents in Claude Code 2.1.302 (October 16, 2026). Subagents started by the main conversation began always running in the background, as in the terminal, rather than Claude choosing. A different rule applied one level down: Agent calls made by a subagent itself began running in the foreground by default in `claude -p`, the Agent SDK, the desktop app and VS Code.